The MCP Registry, the official metadata repository for public Model Context Protocol (MCP) servers, offers four things. Server creators get a single place to publish metadata about their servers. Namespaces are managed through DNS verification. MCP clients and aggregators can discover available servers through a REST API. Installation and configuration information is presented in a standardized form. The registry is in preview, so breaking changes or data resets may happen before general availability.